**Ordering a student handout for a reading lesson**

Students move from an opening task to the passage, then to questions, then to a final check. The opening task gets an `answer_box` only for a written prediction, and the passage is dropped when the text isn't reproduced. After a `page_break`, the exit ticket and its answer space appear together under a heading written for kids.

```
sections:
  "Before you read"        from_shared:anchor_task ; answer_box if a written prediction
  "Text"                   from_shared:passage   (omit when the text isn't reproduced)
  "Read and respond"       for each question k:
                             group[ {type: from_shared, key: qk, label: "k"},
                                    answer_box ]
                           page_break
  "<exit heading, kid-facing>"     group[ from_shared:exit_ticket, answer_box ]
```

Anthropic's `k12-lesson-plan-creation` skill offers this order as its adaptable starting layout for ELA student pages.